**Q: Is "make it faster" a good enough prompt for Claude Code?**

Anthropic's guide to scaling agentic coding uses that exact phrase as its example of a weak prompt. The guide, titled "How to scale agentic coding across your engineering organization," recommends specific technical language in place of vague terms when instructing an agentic coding tool like Claude Code. The stronger version it offers is "Optimize the database query to reduce response time from 2 seconds to under 500ms." That wording names the thing to change (the database query), the measure (response time), the current value and the target value, while "make it faster" supplies none of those.